# Administrator's checklist: plugin and spend visibility in Claude Code

Every item here was added in Claude Code 2.1.333 (November 30, 2026). A mod is an extension that belongs to a plugin and uses the `$` API, and a noun is something one mod provides for other mods to call.

**Before adopting a plugin or marketplace**

- [ ] Run `claude plugin validate` and read the `Runs` list. It shows the commands and servers that the plugin's or marketplace's own files name.
- [ ] Run `claude plugin validate --json` to see the names a mod registers. Calls that may register other names carry a mark.

**After installation**

- [ ] Open the Built-in tab in `/plugin`. Built-in plugins are listed by group with plain names, and the tab shows those that your organization's settings lock on or off.
- [ ] Read the `Used by` row in `/plugin` to learn which mods call a noun that a mod provides.
- [ ] Remember what mods can see. Under `plugin: "engine"`, `$.state` exposes the permission mode and rules, MCP servers, terminal focus and the loaded plugins, all as read-only values.

**In monitoring**

- [ ] Expect `claude_code.plugin_event` records in your OpenTelemetry collector, because any mod can send its own records under that name.
- [ ] For the Claude apps gateway, match `error.details.error_code: spend_limit_reached` in a 429 response to identify a user who has reached their spend limit.